**How far along is a workflow run?**

Showing a user which stage a long job has reached calls for phase data, not just whether the run is running or ended. In Claude Managed Agents (beta), a workflow run is one execution of an agent-written program that directs many agents, and it moves through phases. To reconstruct that movement, for example after a reconnect, list the session's events and pick out `workflow_run.phase_started` and `workflow_run.phase_ended`.